**Q: I normally take half up front. If a draft ends up with a smaller deposit than that, my understanding is that Claude is meant to point it out before the customer sees it. Is that correct?**

A: That's correct. The proposal-builder skill in Anthropic's small-business plugin instructs Claude to flag any terms that are weaker than the owner's usual ones. Its example matches your case: if the owner's standard is a 50% deposit and the proposal says 25%, that is worth saying out loud before it goes to the customer. The skill has Claude pull the owner's standard terms from past proposals rather than invent them.